Code that reads Claude's structured output in C# should cope with finding no parsed value at all. The Claude C# SDK converts every text block in a `Create<T>()` response into your type `T`, and a short query picks out the first one: `Select(block => block.Parsed())`, then `OfType`, then `FirstOrDefault()`. Testing the outcome with `is { } contact` covers the empty case.

```csharp
// ContactInfo is the T passed to client.Messages.Create<T>()
var first = response.Content
    .Select(block => block.Parsed())
    .OfType<ContactInfo>()
    .FirstOrDefault();

if (first is { } contact)
{
    Console.WriteLine(contact.Name);
}
```